The deployment pipeline of a library catalog vendor should remove stale invites from the company's Anthropic organization with nobody signed in. Its maintainer prefers everything in code and begins scripting the permission setup as well.

One piece has to be done by hand. On Claude Platform, unattended access to the Admin API comes from workload identity federation, in which a federation rule lets the pipeline exchange its identity token (a JWT) for an access token. The rule that grants admin access needs two settings that agree. The rule itself carries `oauth_scope: org:admin`, and the service account that it targets has `organization_role` set to `admin`. This particular rule must be created by a human in the Claude Console. The maintainer does that, copies the rule's `fdrl_...` ID into the pipeline as `ANTHROPIC_FEDERATION_RULE_ID`, and adds the organization ID and identity token variables beside it.